The estate-and-tax-brief skill in Claude for Financial Advisors treats a beneficiary that no system reported as missing data, not as an empty designation. Claude is told to hand it to the titling-compare subagent, which checks accounts against the estate plan, as missing and never as "none". The account then comes back "can't compare — actual" on its beneficiary instead of as a missing-beneficiary flag. A beneficiary gap is flagged only when a system that reports beneficiaries shows none on file.